**Workspace setup: two triggers for an owned workspace**

Workspace setup in Claude Tag creates the settings record for a Slack workspace. If your organization owns a workspace that has no record yet, either of two events creates one: Claude is used in the workspace for the first time, or you make your first Set Up Slack Channel request for one of its channels. In the Claude Tag API (beta, Claude Enterprise organizations only), that endpoint is the only one that sets up a workspace. Removing a workspace isn't possible through any endpoint.